**Questions and answers: checking and revising a lesson's pages**

These answers describe what Anthropic's k12-lesson-plan-creation skill (anthropics/k12-teacher-skills) instructs Claude to do with a lesson's Claude Docs and Design canvas. The file `lesson.json` holds the content, and an artboard is one printed page on the canvas.

**May Claude add a student prompt while designing?** Only after it is in `lesson.json` and the plan. Apart from decoration, nothing students read or use belongs on a page unless the file contains it.

**What is compared before handover?** Claude reads the Docs and artboards back against `lesson.json`. The student pages need the same number of tasks as the plan, with the same numbers, reading level and level of thinking. The plan's materials list and the relevant phase must name everything a student page uses. Exit ticket wording must be identical wherever it appears, and a figure or number line the plan discusses must be visible in the Doc or on the Teacher figures page. Mismatches get fixed.

**Why might a table row have no room to write?** Rows left to size themselves around empty cells collapse to almost nothing. Each writing row needs a set height: about an inch and a half for a student's cell, up to two inches for the youngest, and 1+ inches on the observation grid, which starts its own page with its rows sharing that page.

**What happens to a teacher's edits during revision?** They stay. Claude changes `lesson.json` first, then only the requested part. Doc text unlike what Claude wrote is a person's change and is left alone unless it is the part to be changed. Affected artboards are read first, and the canvas is never recreated.